`.terraform.lock.hcl` is the file where Terraform records which release of the Anthropic Terraform provider a configuration uses. Running `terraform init` selects the newest release of the provider and writes that selection into the file. Commit `.terraform.lock.hcl` to version control alongside the configuration. With the file committed, every machine that runs the configuration stays on the recorded release, and that holds until someone runs the upgrade form of the command:

```bash
terraform init -upgrade
```